**Q: My Claude Code slash command copies a file to the clipboard with pbcopy. That should be fine to ship in a marketplace as it is, shouldn't it?**

No. The marketplace-considerations reference of plugin-dev's command-development skill (anthropics/claude-plugins-official) advises avoiding platform-specific commands in distributed slash commands, and it marks !`pbcopy < file.txt` as bad because it is macOS-specific. Its good pattern uses `command -v` to see which clipboard tool exists:

```bash
if command -v pbcopy > /dev/null; then
  pbcopy < file.txt
elif command -v xclip > /dev/null; then
  xclip -selection clipboard < file.txt
elif command -v clip.exe > /dev/null; then
  cat file.txt | clip.exe
else
  echo "Clipboard not available on this platform"
fi
```

The order is `pbcopy`, then `xclip`, then `clip.exe`. When none of the three is found, the command prints a message saying the clipboard is unavailable.